To keep a generated security patch from covering just the call site where a finding was reported, it can be enough to ask the model directly to identify and fix the root cause. The instruction matters because models may otherwise handle a finding narrowly, at that one location. Anthropic gives both the warning and the prompting advice in the patching step of "Using LLMs to secure source code," its May 27, 2026 guide to working with Claude Opus.